Seconds after an administrator tidied up a list of credentials, a language-learning app's staff found that Claude could no longer read their lesson-content server through two of three deployments. No grace period had softened the change.

This is how revocation works on a Claude Enterprise MCP tunnel. When a certificate authority (CA) is revoked, requests fail at once on every install of the tunnel stack that still uses that CA. They keep failing until one of two things happens: the CA is replaced, or an Owner adds it again. The second option has a firm limit, since a CA whose key could be exposed is never added back.

To see the impact ahead of time, the tunnel check has the engineer print each install's CA fingerprint, including stopped installs, before the Owner compares the list with **Certificates** on the tunnel's page.